**Finding information in Slack by asking a question**

A Slack user who needs information from a conversation, a thread, or a file can ask for it in natural language. The search covers all of these kinds of content and, by the account in Anthropic's Slack case study, returns clear, rapid results. Claude models enhance this capability, which the case study lists under the name AI-Powered Search.